# Design note: recovery and stored state for Security posture ingestion

**Context.** An integration sends Security posture activities from the Claude Compliance API Activity Feed to a security information and event management (SIEM) system. Its frequent job re-reads the past 4 hours and skips activities whose `id` it already stored. This note covers how it recovers from gaps and which state it keeps.

**Second job.** Once a day the same read loop runs with a 15-day look-back window instead of the 4-hour one. The longer window picks up an activity that becomes queryable up to 14 days after its `created_at`.

**Failure policy.** A request that fails after its retries ends the run, because the following run rereads its whole window. If runs fail or stop for more than 4 hours, the activities they missed are read by the next daily re-read.

**State.** Two things persist:

1. The stored activity `id` values, with the time each was stored.
2. The start time of every daily re-read that completes.

**Pruning.** An `id` may be deleted only when it was stored more than 16 days before the latest recorded start. The cutoff is measured from that recorded start, so it does not advance while daily re-reads are failing.

**Choosing `created_at.gte` for the daily job.**

| Situation | Value |
|---|---|
| Normal daily run | 15 days before now |
| More than a day since the latest recorded start | 15 days before that start |
| No start recorded | As far back as needed |

The last case is bounded by retention: the Activity Feed keeps activities for 6 years.